**Closing the ticket too early on a repaired conversation**

A user's stored Claude API conversation was rejected on each attempt until an engineer stripped the invalid thinking blocks by hand; session-wide `"drop_block"` (beta `thinking-binding-controls-2026-08-01`) is the other remedy. Fresh `thinking` blocks in it now pass the check and will continue to unless earlier content changes again. The work is unfinished, though, because new sessions remain exposed until the cause is located. Constant failure of a saved session signals an edit stored in its history.